**Posting in Microsoft Teams through the local connector**

Starting a new Teams conversation and posting in an existing one are separate permissions in Claude Desktop's local Microsoft 365 connector. Opening a 1:1 or group chat requires `Chat.Create`, whereas writing a message in a chat that is already there requires `ChatMessage.Send`. Channels have their own write scope: posting a message or a reply in a Teams channel depends on `ChannelMessage.Send`.